**Pinned, forwarded and channel messages in Zoom Team Chat**

A channel's pinned history messages are listed with GET `/chat/channels/{channelId}/pinned`, which Zoom names `listChannelPinnedMessages`. A forwarded message is fetched by its forward ID with GET `/chat/forwarded_message/{forwardId}`, named `getForwardedMessage`. Operations on a channel message go through PATCH `/chat/channel/message/events`, where "channel" is singular, under the name `PerformMessageOfChannel`. The `team-chat.md` reference of the Zoom plugin in anthropics/knowledge-work-plugins files all three under the Zoom Team Chat API's Chat Messages tag.